**Questions new developers ask about the SDK computer toolset**

The computer toolset is a beta class in Anthropic's Python and TypeScript SDKs that lets Claude see desktop screenshots and use the mouse and keyboard. You supply the *driver*, the class that operates the desktop. You can also supply `confirm`, a callable that approves or refuses each call.

*Why did my driver fail before any request was sent?*
It probably implements `type`, `key`, or `hold_key` and was built without `confirm`. Any one of those keyboard tools makes `confirm` mandatory, and the constructor raises a configuration error when it's absent. The requirement lifts only if `configs` turns those tools off.

*Do I have to enable each tool I write?*
No. Implementing a computer tool is enough, because each one is on by default.

*Will the SDK show an approval prompt?*
It never asks anyone. Calls that your `confirm` approves get run. A driver with no `confirm` has every call run, clicks included.

*If a person says no, is the session over?*
The run keeps going, and the refused call receives an error result. After a refused `type`, Claude reads:

```
The user did not grant permission to run 'type'. Do not retry it unless the user asks you to.
```

*What does Claude see after an approved call?*
That depends on the tool's return value. `screenshot` and `zoom` return a `BetaScreenshotResult`, delivered as one image block. `cursor_position` returns a `BetaComputerCursorPositionResult`, delivered as `X={x},Y={y}`. The remaining tools return either nothing or a single line of text. For those, Claude gets a short confirmation such as `Clicked.`, followed by your line in a separate text block.